**Lab: list Slack workspaces and inspect the response**

*Goal.* See which Slack workspaces are connected to Claude Tag, Claude's teammate role in Slack, using the Claude Tag API. The API is a beta for Claude Enterprise organizations only.

*Setup.* Export an Enterprise Admin API key, created by your primary owner, as `ANTHROPIC_API_KEY`. This lab changes nothing, so the `read:claude_tag` scope is enough; `write:claude_tag` is for making changes.

*Part 1: Python SDK.*

```python
import anthropic

client = anthropic.Anthropic()

workspaces = client.beta.organization.claude_tag.slack_workspaces.list()

for workspace in workspaces:
    print(f"{workspace.id}: {workspace.slack.workspace_id}")
```

Observe two things the code never spells out. It sets no beta header, because the SDK sends `experimental-claude-tag-2026-10-21` on its own, as the `ant` CLI also does. Every request needs that value. The code has no paging logic either, because iterating fetches more pages automatically.

*Part 2: the raw JSON.* The response wraps workspaces in a `data` array, next to a `next_page` field. A shortened example, with two fields removed:

```json
{
  "data": [
    {
      "type": "slack_workspace",
      "id": "slws_011CZkZnWa7xPc3uJfZe5LgT",
      "slack": {"workspace_id": "T01ABCD2EFG"},
      "created_at": "2026-09-02T17:04:11Z",
      "updated_at": "2026-10-06T09:41:53Z"
    }
  ],
  "next_page": null
}
```

*Check yourself.* Which two fields were removed? They are `settings` and `sources`. Each has the keys `enabled`, `instructions`, `model`, `environment_id`, `guest_policy`, and `reply_mode`. Channel objects carry the same seven top-level fields and the same six inner keys.